Viewing the Cost page in the Claude Console was off limits to one group of users who could already open the Usage page. Anthropic removed that restriction on June 23, 2025, after which both pages were available to them. The users affected by the change were those assigned the Developer role.